**Worked Example: Drafting a Document with Zoom Canvas and Claude**

Zoom Canvas is listed on the Claude marketplace (claude.com/marketplace/plugins/zoom-canvas) with the tagline "Create, organize, and share files effortlessly." The listing says that connecting it to Claude lets users create, find, edit and share documents while staying in the conversation. This example follows one hypothetical user and pairs each request with the listed tools whose names fit it.

1. **Find existing material.** The user asks Claude whether a document on a topic already exists. The name `canvas_file_search` fits this request, and `canvas_get_file_metadata` and `canvas_list_all_file_children` are related file tools.
2. **Start a draft.** With nothing suitable found, the user gives Claude some rough ideas. Turning ideas into drafts is a capability that the listing names, and `canvas_create_file` is the file tool named for creation.
3. **Revise.** After comments come in, the user asks for changes. According to the listing, users can refine content based on comments. Its two block tools are `canvas_insert_block` and `canvas_delete_block`.
4. **Check the result.** The listing says that updates can be previewed right in the chat.
5. **Clean up.** Should the user want a file removed, `canvas_delete_file` is the matching name.

The listing also includes `canvas_get_spec`, which this example does not pair with a step.